**Is it safe to kill a self-hosted worker while memory stores are mounted?**

*Force-killing the Managed Agents worker process: any consequence for memory?*

There are two. A self-hosted Claude Managed Agents (beta) worker keeps a local copy of each attached memory store and uploads the agent's edits when it syncs. A worker that is killed gets no teardown at all, so edits that haven't synced yet are lost. The store directories under `/mnt/memory/` also stay on the filesystem.

Those leftovers can block later sessions, since a worker fails a work item if anything already exists at a store's mount path. A graceful stop avoids both problems: the worker uploads new and changed files and then removes the directories.